A junior platform engineer is writing a small report on which tools each of his company's agents take links from, and he plans to lowercase every tool label before matching. The Anthropic Terraform provider's schema (public beta) treats letter case as significant. In `anthropic_beta_agents`, its data source for listing Claude Managed Agents, two lists sit under `items.tools.agent_toolset_20260401.configs`:

```
web_fetch.url_sources.server_tool_results.except.tools
web_fetch.url_sources.server_tool_results.only.tools
```

The first names tools whose results do not contribute fetchable URLs, and the second names tools whose results do. An entry in either list has a single read-only attribute, `name`, a String giving the name of the tool. That name is compared exactly, so upper and lower case letters are different. His report should keep each `name` as returned and match it character for character.